# Proof before passing

"Long-running conventions for this project" is the title of an example project file, `claude-code-config/.claude/CLAUDE.md`, in Anthropic's GitHub repository anthropics/cwc-long-running-agents. The file is licensed Apache-2.0 and marked Copyright 2026 Anthropic PBC. It sets conventions for a long-running Claude Code agent, among them a progress-file handoff between sessions, working on one feature at a time, and proof before passing. The last of these defines when the agent may call a test passing.

Three steps are required, and a test earns the label only after all of them:

1. The test has been run against the live app, by a Playwright screenshot or an equivalent.
2. The screenshot or console log that resulted has been opened with the Read tool.
3. Claude has confirmed that it shows what it should.

Producing evidence and looking at it are separate steps in this definition. A screenshot that was captured and never opened satisfies the first step and fails the second.

The written rule is backed by a hook named `verify-gate`. It denies writes to `test-results.json`, the results file that the user creates in the project, until the agent has opened evidence such as a screenshot or console log. The config's README gives this minimal starting point for the file:

```json
{ "feature-1": { "passes": false }, "feature-2": { "passes": false } }
```

According to the README, the file can take any shape, its name can be overridden with `RESULTS_FILE`, and evidence is tracked at the session level, so any screenshot opened unlocks one write. The `CLAUDE.md` closes the rule with a direct instruction about the gate: "Do not try to work around it."